# Agenda: what to settle with your Anthropic account team before offering ZDR

Several steps toward offering zero data retention (ZDR) to your customers on Claude Platform depend on answers from your Anthropic account team. These three items make a useful meeting agenda.

**Item 1: Legacy ZDR.** Before the meeting, look at a new workspace's setting on the Data retention page of the Claude Console (platform.claude.com/data-controls/retention). That setting tells you whether you have Legacy ZDR. If you don't, your workspaces are on standard data retention, and accepting the Platform Zero Data Retention terms won't change that on its own. Ask about getting Legacy ZDR, and hold off on separating eligible traffic from other traffic until you've asked.

**Item 2: linked organizations on cloud platforms.** If your organizations are linked in the Verification Portal, a single acceptance of the terms reaches only those that are set to **Customer use** and aren't HIPAA-ready. List every linked organization that's on a cloud platform, and ask the account team to check the **Customer use** setting for each.

**Item 3: offerings that end users can't prompt.** End users are people outside your company who use your product or service. If they have no way to direct or prompt the model, classify each offering in your product. Then bring these questions:

* Can you confirm that we have only non-promptable offerings?
* How does the eligibility check apply to us?
* How should we separate traffic?
* How many user profiles do we need?

Your own classification doesn't waive the terms. You can go without the Platform Zero Data Retention terms for those offerings only after the account team gives that confirmation, and the other three questions need answers either way.